**Pairing session: two developers budget a ticket classifier on Claude Sonnet 5.5**

*Priya:* I put $2 per million input tokens and $10 per million output tokens in the sheet for `claude-sonnet-5-5`. Are we finished?

*Tomás:* Those are base prices. Half our tickets can go through the Message Batches API, and Batch API requests take 50% off input and output. We also reuse one long prompt, so prompt caching applies, with its own rates for writing a prompt to the cache and reading it back.

*Priya:* Do I have to hunt those down one feature at a time?

*Tomás:* No. The Claude Platform Pricing page, https://platform.claude.com/docs/en/about-claude/pricing, carries the full price list, and batch discounts and caching rates are both part of it. For Claude Sonnet 5.5, a 5-minute cache write is $2.50 per million tokens, a 1-hour write is $4, and a read is $0.10.

*Priya:* Then a read costs 5% of input. I'll apply that to every model column.

*Tomás:* That would be wrong, because the read price differs by model. It's 5% on Claude Sonnet 5.5 and Claude Sonnet 5.6, but 2.5% on Claude Fable 5.2.

*Priya:* Understood. How far ahead can the forecast assume this model exists? I opened "Model IDs and versioning" for that.

*Tomás:* That page covers how IDs, aliases and pinned snapshots work. Lifecycle status is a different subject, handled by "Model deprecations" at https://platform.claude.com/docs/en/about-claude/model-deprecations, which is where retirement commitments get published. Claude Sonnet 5.5 is Active (legacy) and retires not sooner than September 28, 2027.

*Priya:* I'll add a second column for Claude Sonnet 5.6. Its base prices are the same $2 and $10.